**After we added Claude Tag allow entries, a tool using a client certificate failed, and our auth header to `ghcr.io` vanished. Related?**

Both fit how allow entries behave. Agent Proxy, which enforces a Bundle's domain entries, decrypts the requests going to an allow entry's hosts. Client certificates and certificate pinning break under that decryption, so tools depending on either can fail. The missing header is a second effect: on some Anthropic and GitHub hosts, `ghcr.io` among them, Agent Proxy strips an `Authorization` header that Claude set itself. Before allowing a host through the Claude Tag API (beta, Claude Enterprise organizations only), check whether your tools for it rely on any of these mechanisms.